# Briefing: the limits of the tres-rollup-review skill

The `tres-rollup-review` skill ships in the TRES Finance plugin for Claude Code. It computes which sub-transactions a rollup rule will claim and flags real problems. Several neighbouring jobs are assigned elsewhere or ruled out.

**Design and changes.** Proposing new rollups or optimizations belongs to a sibling skill, `tres-rollup-rules`, and the review skill tells Claude never to do it. Executing mutations is forbidden as well. What remains is measuring impact and raising flags, and each flag must come with evidence: a count, a date, a config value or a transaction hash.

**Superseded rules.** Active and Pending are the only live statuses. DISABLED rules are superseded versions, so Claude is instructed never to query them, compare against them or flag them.

**Configuration validation.** The TRES Finance mutation that creates a rollup rule already enforces four things and reports failures as blocking `validationIssues`: date order, an identifier placed on the wrong direction, mutually exclusive prefixes and a bad `cutoffTime`. The review skill therefore has no separate config-validation check and does not re-validate them. One date choice is explicitly approved: setting a start date to clear a locked period, while leaving the end date open, is a good use and draws no flag.

**Resolving overlap.** Two rules can match some of the same sub-transactions without creating a blocking problem. The TRES Finance engine works through rules one at a time in order of id, the primary key, so a sub-transaction that fits several rules consistently ends up claimed by the same one. The skill reports such overlap for awareness and leaves both rules standing.